**`previous_fix_held`, `prior_ncr_refs` and `recurrence`**

`previous_fix_held` is a boolean-or-null field that `ncr-writeup` writes to the quality register record in Anthropic's claude-for-manufacturing plugin. It is null when there is no prior record or no searchable history, and a null is never read as true. Two neighbouring fields come from the NCR (nonconformance report): `prior_ncr_refs` is drawn from its `related_records`, and `recurrence` is its value, unchanged.

```yaml
recurrence: first_occurrence
prior_ncr_refs: []
previous_fix_held: null
```